A volunteer developer for a food bank, Amara, wants certain pages of her Express app closed to people in the wrong staff group, with a refusal that tells them which groups are accepted.

The partner-built `zoom-plugin` in anthropics/knowledge-work-plugins shows a fitting middleware in its authorization-patterns reference, as a pattern for one's own backend. `requireRole(allowedRoles)` reads the role from `req.user?.role`, which the app's own auth system supplies. A missing or disallowed role gets HTTP 403, and the body reports the accepted roles and the caller's role, or `'none'` when absent. An allowed role passes on through `next()`.

```javascript
function requireRole(allowedRoles) {
  return (req, res, next) => {
    const userRole = req.user?.role; // From your auth system
    
    if (!userRole || !allowedRoles.includes(userRole)) {
      return res.status(403).json({
        error: 'forbidden',
        message: 'Insufficient role permissions',
        required_roles: allowedRoles,
        your_role: userRole || 'none'
      });
    }
    
    next();
  };
}
```